A C# developer adding Claude to a construction-estimating desktop product has listed three chores: sign each call for AWS, assemble the right address for the region, and attach the workspace ID to every request. The Anthropic client SDK already covers all three with a client built for Claude Platform on AWS. It performs SigV4 (AWS Signature Version 4) signing, constructs the base URL from the region, and sets the `anthropic-workspace-id` header, which identifies the workspace that a request targets. The client is in beta, and its name depends on the language:

| Language | Client |
| --- | --- |
| C# | `AnthropicAwsClient` |
| Python | `AnthropicAWS` |
| TypeScript | `AnthropicAws` |
| Go | `anthropicaws.NewClient()` |
| Java | `AwsBackend` |
| PHP | `Anthropic\Aws\Client` |
| Ruby | `Anthropic::AWSClient` |
| Rust | `aws::Client` |

For the estimating product, that means `AnthropicAwsClient`, installed with `dotnet add package Anthropic.Aws`. It reads `ANTHROPIC_AWS_WORKSPACE_ID` and `AWS_REGION` from the environment automatically.